Cache writes and cache reads have separate prices on Claude Opus 4.8, quoted per million tokens (MTok). A 5-minute cache write costs $6.25 / MTok, and a 1-hour cache write costs $10 / MTok. A cache read costs $0.50 / MTok, which equals 10% of this model's $5 base input price. Other Claude models may use a different percentage for prompt caching reads.